**Q: Our service account has an explicit membership entry in the default workspace. If I delete that entry through the API, the account loses access to the default workspace completely, correct?**

Not quite. With the Remove Workspace From Service Account endpoint in the Claude API's beta organization API, deleting an explicit default-workspace membership row reverts the service account to the implicit `workspace_user` membership. The explicit row goes away, but the account is still a member of the default workspace.

```
DELETE /v1/organizations/service_accounts/{service_account_id}/workspaces/{workspace_id}
```

Sending the same request a second time won't finish the job. At that point the DELETE targets the implicit default-workspace membership, and that call returns 200 as a no-op while the membership persists.